**On-call runbook: MCP tunnel has no connection to the edge**

Use this runbook when an MCP tunnel on Claude Platform (research preview) fails to connect at all. In the tunnel stack, cloudflared is the component that opens the outbound connection to the tunnel edge, and `TUNNEL_TOKEN` is the token supplied to it.

1. **Open the cloudflared logs before anything else.** The edge connection is the first of the tunnel's three layers, ahead of inner TLS to the proxy and ahead of routing to the upstream MCP server.

2. **Set aside messages about UDP receive buffer sizes.** cloudflared might print these warnings, and they can look like the cause during an outage. They are advice on tuning QUIC and do not report a failure, so keep reading.

3. **Examine `TUNNEL_TOKEN`.** Ask three questions. Is it set in the running deployment? Has it expired? Does it match the original value exactly, or was it damaged in copying? A bad answer to any of them is a common reason for a tunnel that will not connect.

4. **Examine the firewall.** cloudflared needs outbound access to the tunnel edge on port 7844, over TCP/UDP. Ask the network owner whether a rule blocks that port for either protocol. A rule set that opens other outbound ports and omits 7844 is enough to produce this symptom.

5. **Hand off once the tunnel connects.** If requests still fail at that point, continue with the next layer, inner TLS from Anthropic to the proxy.

In the incident notes, record which cause applied, and label any UDP buffer warning you paste in as informational.